**Some people who sign in to my app with Claude have addresses ending in `privaterelay.appleid.com`, and they say my welcome email never showed up. Is the claim wrong?**

The claim reports the address on the person's Claude account, and that can be an Apple relay address. With signing in with Claude (beta), the ID token's `email` value may be on either of two relay domains: `privaterelay.appleid.com` or `private.icloud.com`.

Delivery to such an address isn't assured, so messages from your app might never reach the person. Ask them for a contact address you can write to. Check for both domains when deciding whom to prompt, since looking only for the one you've seen would miss people on `private.icloud.com`.